**Q: I stepped away from Claude Code in auto mode and missed the two-minute countdown prompt. I assume the session is dead and I have to start over?**

Your session continues. The countdown, shown as `Claude Code will automatically block this request`, can appear after auto mode's classifier model blocks three times in a row. When time runs out, Claude Code blocks that action and Claude keeps working.

To let Claude retry, run `/permissions`, open the **Recently blocked** tab, and approve the action.

You may also find another prompt waiting when you return. Outside Code Mode, the next prompt in that same run of blocks waits until you answer it. If you're at the keyboard for a future countdown, pressing the Up or Down arrow key keeps the prompt waiting.